**I understood that under Multi Round-Trip Requests, asking for input kills the tool call and the client has to resend it. Is that also true when the tool runs as a Task?**

No. In the persistent workflow of MCP proposal SEP-2322 (Multi Round-Trip Requests, created 2026-02-03), which uses MCP Tasks, a request for more information leaves the original operation, such as the tool call, alive. The server can resume processing once the client supplies what it asked for.

The reasoning is that Tasks are likely to run longer, have state associated with them, and probably cost more to compute. Retrying the original request belongs to the SEP's ephemeral workflow, for tools that accumulate no server-side state. SEP-2322 is a historical record, so confirm details against the current MCP specification.